An organization comparing Claude Platform, Claude Platform on AWS, and Claude Models on Google Cloud (Anthropic managed) will find no difference in one number: each sets a retention period of up to 28 days, counted from the sending of the request, for the encrypted copy of prompts, responses, and model reasoning that automated safety monitoring uses. That encrypted copy is called Sealed Safety Data, and it belongs to Enterprise Frontier Safeguards (EFS), which is in beta.